**Does the PDF skill in the research-agent demo mention pdftk at all, or only qpdf?**

It covers both. The `pdf` skill in the research-agent demo of the anthropics/claude-agent-sdk-demos repository lists pdftk among its command-line tools, with the condition "if available". Three pdftk commands appear, one each for merging, splitting and rotating:

```bash
# Merge
pdftk file1.pdf file2.pdf cat output merged.pdf

# Split
pdftk input.pdf burst

# Rotate
pdftk input.pdf rotate 1east output rotated.pdf
```

The first joins two input files into `merged.pdf`, the second splits `input.pdf`, and the third writes a rotated result to `rotated.pdf`.